# Code review: a history helper that drops tool use blocks (Claude API, Python)

**Change under review:** a Python chat application built on the Claude API now offers tools, meaning functions that Claude can ask the application to call. The history code was left as it was. Here `reply_text` is the text taken from Claude's reply.

```python
def add_assistant_message(messages, text):
    messages.append({"role": "assistant", "content": text})

add_assistant_message(messages, reply_text)
```

**Comment 1: the reply is no longer always one text block.** This code was written for text-only responses. Once Claude chooses to use a tool, the API returns an assistant message whose `content` list has multiple blocks. One of them is a tool use block, which identifies the tool to call and its parameters. Saving `reply_text` alone discards that block.

**Comment 2: nothing else remembers it.** Claude does not store conversation history between API calls. The `messages` list is the application's responsibility, and with tool responses it has to keep the entire content structure of the assistant message, every block included.

**Requested fix:** record the full content of the `response` object returned by `client.messages.create()`.

```python
messages.append({
    "role": "assistant",
    "content": response.content
})
```

Appending `response.content` keeps the text block and the tool use block together, which is crucial for maintaining context in the API calls that follow.

**Comment 3: update both helpers.** Helpers such as `add_user_message()` and `add_assistant_message()` that support only a single text block must be changed to handle multi-block content, including tool use blocks. Please revise the pair so that each accepts those richer content structures before this change is merged.